Marketers who hold a Eulerian Technologies account and want to put questions about their data to Claude in ordinary English can do so through a direct connection between the two. The topics open to that conversation are marketing analytics, multi-touch attribution, audience segments and the activation of campaigns. The connection is the Eulerian Marketing Platform MCP, whose Claude marketplace page (claude.com/marketplace/plugins/eulerian-marketing-platform) carries an "Add to Claude" link.